"We'll take the highest version number, since it must write the longest documents." That was the plan at a company generating 180K-token parts catalogs for vintage motorcycles in nightly batches, until the developer checked Claude Sonnet 5.6's limits.

Claude Sonnet 5.6 writes at most 128K output tokens, and extended output, the beta that lifts the ceiling in batches, is not available for it. Claude Opus 5.6 and Claude Mythos Preview are in the same position. Claude Fable 5, 5.1 and 5.2 and Claude Mythos 5, 5.1 and 5.2 also have a 128K maximum, and no batches beta ceiling is listed for them.

The developer has two routes on the Claude API. One is to split each catalog so that every request stays within 128K, thinking included. The other is Claude Sonnet 5.5 or Claude Opus 5.5, which reach 300K in batches with the beta.